**Q: I maintain an MCP server and assume Claude supports MCP 2.0 by now. Is that so, and which extensions come with it?**

Your assumption holds. In its changelog entry announcing the Claude directory submission portal, Anthropic states: "Claude supports MCP 2.0, with the MCP Apps and Enterprise Managed Auth extensions." The two named extensions are therefore MCP Apps and Enterprise Managed Auth. The same announcement says that developers on paid Claude plans can submit plugins to the Claude directory through the portal, either by pointing it at a remote MCP server or by submitting a GitHub repo that bundles MCP servers and skills.